**Q: We have one hand-tuned Claude Managed Agents agent, plus a batch whose configs are generated from rows in our product catalog. Same tooling for both?**

Split them by who maintains the configuration. The hand-tuned agent belongs in a version-controlled file synced with `ant apply`, the `ant` CLI command for agents and environments. Files plus `ant apply` are preferred for anything a human maintains.

The generated batch is programmatic provisioning, which is the case for the SDK's `agents.create()`. That call is the in-code equivalent of defining the agent as a file. Run it once per agent as a setup step and store each returned ID, for example next to its catalog row. Calling it per request or per run would pile up orphaned agent objects and add create latency to each invocation.